# Worked Example: From an Activity Feed Event to a Leaf Hash

The Access Transparency transparency log (beta, read through the Claude Compliance API) stores each event as a leaf. To check an event against the log, you rebuild the leaf's bytes and hash them. Suppose the Activity Feed serves this event:

```json
{
  "id": "activity_01GPXmAhizavrUuoXNn3tzeA",
  "type": "anthropic_access",
  "created_at": "2025-07-08T18:40:00Z",
  "accessed_at": "2025-07-08T18:39:58Z",
  "organization_id": "org_015gtSHLz269eTwgrH8NX5yk",
  "organization_uuid": "25f6429a-3293-49bf-afed-cb312911554b",
  "workspace_id": "wrkspc_01PaGUP2rbg1XDh7Z9W1CEpd",
  "workspace_uuid": "b6ce2143-1083-d4a7-247c-17530f55a076",
  "accessor_department": "Trust & Safety",
  "reason_code": "safety_review",
  "actor": { "type": "anthropic_actor", "email_address": null },
  "resource_details": { "type": "message", "id": "msg_01HXAMPLE12345678" },
  "transparency_log_leaf_index": 17
}
```

**Step 1: select fields.** A leaf version defines a fixed field set, and served fields outside it are ignored. Here `workspace_uuid` and `transparency_log_leaf_index` drop out, leaving the 11 required keys.

**Step 2: complete the nested objects.** `actor` and `resource_details` carry exactly their documented keys. The event has no `resource_details.parent`, but the leaf includes it as `null`. Both `parent` and `actor.email_address` are always `null`.

**Step 3: canonicalize.** Sort the object keys, remove insignificant whitespace, and escape strings minimally. The result contains no numbers:

```json
{"accessed_at":"2025-07-08T18:39:58Z","accessor_department":"Trust & Safety","actor":{"email_address":null,"type":"anthropic_actor"},"created_at":"2025-07-08T18:40:00Z","id":"activity_01GPXmAhizavrUuoXNn3tzeA","organization_id":"org_015gtSHLz269eTwgrH8NX5yk","organization_uuid":"25f6429a-3293-49bf-afed-cb312911554b","reason_code":"safety_review","resource_details":{"id":"msg_01HXAMPLE12345678","parent":null,"type":"message"},"type":"anthropic_access","workspace_id":"wrkspc_01PaGUP2rbg1XDh7Z9W1CEpd"}
```

**Step 4: prefix and hash.** The entry is the version byte followed by the UTF-8 bytes of that JSON. The leaf hash follows RFC 6962: `SHA-256(0x00 || entry)`. This event lacks the optional `user_profile_id`, so it is rebuilt under both `0x01` and `0x02`, with identical JSON and a different first byte:

| Version byte | Leaf hash (base64) |
| --- | --- |
| `0x01` | `6ro7vTcFq+sYDZiiGvZaFetUIoMSLig3DGDrCKK1HFU=` |
| `0x02` | `1iKC1LbEakcNTfp8OwW4LtItQu4+/K/pzaDDLVIA5XE=` |

The event verifies if its inclusion proof matches either hash. While evaluating that proof, interior nodes of the Merkle tree hash as `SHA-256(0x01 || left || right)`.